**Q: I maintain one script that should create telemetry destinations on the Claude API, Claude Platform on AWS, and Google Cloud (Anthropic managed). Do I need three different payloads?**

One payload works as the pattern for all three. The reference requests share the `anthropic-version: 2026-10-21` header and this JSON body:

```json
{"endpoint_url": "https://gateway.example.com", "workspaces": {"type": "all"}}
```

The differences are the URL, the authentication method and one AWS header:

- **Claude API:** host `api.anthropic.com`, with `Authorization: Bearer $ANTHROPIC_API_KEY`.
- **Claude Platform on AWS:** host `aws-external-anthropic.$AWS_REGION.api.aws`, AWS SigV4 signing with an `x-amz-security-token` header, plus `anthropic-workspace-id: $ANTHROPIC_AWS_WORKSPACE_ID`.
- **Google Cloud (Anthropic managed):** host `claude.googleapis.com` with the prefix `/v1/projects/$ANTHROPIC_GOOGLE_CLOUD_PROJECT/locations/global/claudeOrganization/invoke`, and a Bearer token from `gcloud auth application-default print-access-token`.

Every URL ends in `/v1/organizations/telemetry_destinations`, and each request is a POST.